**Q: Could someone show me a small coding agent on `claude-opus-5-6` that has the built-in tools but can't search or fetch web pages? I'm using Python.**

This Claude Managed Agents definition does that:

```python
agent = client.beta.agents.create(
    name="Coding Assistant",
    model="claude-opus-5-6",
    tools=[
        {
            "type": "agent_toolset_20260401",
            "default_config": {"enabled": True, "permission_policy": {"type": "auto"}},
            "configs": [
                {"name": "web_fetch", "enabled": False},
                {"name": "web_search", "enabled": False},
            ],
        },
    ],
)
```

`agent_toolset_20260401` is the built-in toolset, and `default_config` turns it on with the `auto` permission policy. The two `configs` entries then switch off `web_fetch` and `web_search`. Under `auto`, a tool call can pause for approval, so your event-stream loop has to answer it. Answer `deny` when nobody is watching the run.